A second-year student is unsure whether to keep studying programming, because relatives keep telling him that machines will soon do the job.

One opposing view comes from Windsurf, a company whose coding platform runs on Claude. Anthropic's case study says Windsurf envisions a future where AI amplifies rather than replaces developers, and believes that closer work with AI will expand software development rather than contract it, even as the role evolves. Anshul Ramachandran of Windsurf explained the reasoning: "When you give organizations the ability to build more, they'll take full advantage of it." He then made a prediction: "AI won't reduce the number of developers. It will create more, working in partnership with AI to build bigger things faster." The student should read this as Ramachandran's forecast and Windsurf's vision.